Handing Claude a link in place of image bytes takes a type and an address. The Python request below sends `claude-opus-5-6` a hosted JPEG with no encoded string and no media type. It would need rewriting with base64 for Claude Models on Google Cloud (Google managed) or Amazon Bedrock, where links cannot be used. The mechanism is the URL image source, written `{"type": "url", "url": "https://..."}`.

```python
import anthropic

client = anthropic.Anthropic()
source = {"type": "url", "url": "https://platform.claude.com/docs/images/vision-example.jpg"}
message = client.messages.create(
    model="claude-opus-5-6",
    max_tokens=1024,
    messages=[
        {
            "role": "user",
            "content": [
                {"type": "image", "source": source},
                {"type": "text", "text": "Describe this image."},
            ],
        }
    ],
)
```